**Migration guide: replacing a hand-written Go tool loop with the tool runner**

Many Go programs start on the Claude API with a manual tool loop. Such a loop declares its tools with `ToolParam`, looks at `StopReason` on every response, executes the requested tools in your own code, and sends `tool_result` blocks back to the model. The Go SDK's tool runner (`BetaToolRunner`, beta) performs that cycle for you.

**Step 1: check that you should migrate.** Keep the manual loop when a person has to approve a tool call first, or when you need custom logging or conditional execution. Keep a manual loop for async tools as well, since the runner doesn't support them; they follow the async-tools pattern instead of the standard loop. In every other case the runner is the recommended option.

**Step 2: swap the schema map for a struct.** With `ToolParam`, the input schema is a map that you write out:

```go
InputSchema: anthropic.ToolInputSchemaParam{
    Properties: map[string]any{
        "a": map[string]any{"type": "integer"},
        "b": map[string]any{"type": "integer"},
    },
},
```

The runner generates the schema automatically from `jsonschema` tags on a Go struct:

```go
type AddInput struct {
    A int `json:"a" jsonschema:"required,description=First integer"`
    B int `json:"b" jsonschema:"required,description=Second integer"`
}
```

Pass a handler that takes this struct to `toolrunner.NewBetaToolFromJSONSchema`, along with the tool's name and description.

**Step 3: delete the pause handling.** A manual loop has to re-send the request when `StopReason` is `anthropic.StopReasonPauseTurn`, which signals that a server-side tool reached its iteration limit. The runner resumes a `pause_turn` by itself. It also declines to run any tool call that `max_tokens` cut off.